# AI Fluency for Scientists (beta): Course Profile

AI Fluency for Scientists is a Claude Academy course, offered in beta, that gives researchers a structured way to approach their work in an AI-fluent manner. It contains 40 lessons and takes about 3 hours. Individual lessons run from 2 to 7 minutes, and most of them are hands-on exercises carried out in Claude. The course does not award a completion badge.

## Intended audience

The course is written for working scientists in the life sciences, whether their work is at the bench, computational or clinical. It assumes no prior experience with AI.

## Abilities the course teaches

A learner who finishes the course should be able to do three things:

1. Get help analyzing sensitive data without sharing the data itself.
2. Request answers that can be checked, with the code, the assumptions and the sources shown.
3. Hand off an entire workflow and then test whether the result can be trusted.

## Things the learner builds

The exercises also leave the learner with three working products.

| Product | What it does for the scientist |
|---|---|
| A workspace | Claude already knows the research there, so the scientist stops explaining it. |
| An agent | It finds the new papers in the scientist's field and reports on them every week. |
| A five-task benchmark | It shows whether a new model is better at the scientist's own work. |

A bench biologist who has never used an AI tool meets the entry requirements as fully as a computational biologist does.